A knowledge manager at a consultancy wants Claude to search years of project reports as one collection. Before recommending anything, he checks which tools would be available for building that collection and looking things up in it.

LlamaParse can index documents and search across them, and its plugin for Claude includes eight tools with "Index" in their names: `createIndex`, `syncIndex`, `getIndexStatus`, `listIndexes`, `findFilesInIndex`, `grepFileFromIndex`, `readFileFromIndex`, and `retrieveFromIndex`.

The marketplace listing describes four filesystem-style ways of searching indexed documents: locating relevant files, grepping for pattern matches, reading a file in full, and running hybrid retrieval. The names of the last four tools line up with those four actions. His firm would need a LlamaParse account to use the plugin.